A script that Claude writes only to read a workbook and a script that rewrites it usually get the same approval value in Claude for M365 OpenTelemetry traces. With the user in "Accept all edits" or "Ask before edits" mode, both normally show `deferred`. Under "Skip all permissions", both normally show `auto_accept`. The script tool `execute_office_js` shares this pattern with `store_blob` and four Outlook tools: `update_writing_style`, `set_appointment_recurrence`, `present_draft_event` and `present_draft_email`. The attribute holding the value is `tool.accept_decision`, which Claude Enterprise organizations and direct-provider deployments can read in a collector that they operate.